**Does the plugin-dev toolkit ship any sample settings files I can copy from?**

Yes. The plugin-dev toolkit in the GitHub repository anthropics/claude-plugins-official has a skill called plugin-settings, and its examples folder contains `example-settings.md` (full path `plugins/plugin-dev/skills/plugin-settings/examples/example-settings.md`). That file gives four templates for Claude Code plugin settings files:

1. Basic configuration
2. Advanced configuration
3. Agent state file
4. Feature flag pattern

Each template is a complete `.local.md` file under `.claude/`, with settings in frontmatter and a markdown body below. The same file also shows how a hook reads those settings, what to put in `.gitignore`, and how users edit the files.